**`onUserVideoStatusChanged` in the Zoom Video SDK for Windows**

`onUserVideoStatusChanged` is the callback in which a developer should subscribe to video when a subscription fails in the Zoom Video SDK for Windows. That advice comes from the troubleshooting links of the `video-sdk/windows` skill, part of the partner-built Zoom plugin in Anthropic's `knowledge-work-plugins` repository. The skill pairs the tip with its Video Rendering guide, `examples/video-rendering.md`, which covers displaying video with the Canvas API.